Every agent in a Claude Managed Agents (beta) workflow run uses tokens, so a developer who wants a spending limit should decide on it before creating the session, as there is no way to attach one afterwards. The limit covers the session's spend with runs included. Hitting it pauses runs, and those paused for this reason continue after the limit is increased or taken away. The control is the session budget, set at session creation, with its amount in cents.